Skill and plugin scanning, the automatic check for malicious content in third-party skills and plugins, is an Enterprise plan feature. It is available in three places: Claude, Claude Cowork, and Enterprise plugin marketplaces. In each of them, the check runs when a third-party skill or plugin is uploaded or edited, before that item can run in the organization.